A punk venue poster might carry larger, more aggressive type than the identity of a minimalist ceramics studio. The contrast shows that context sets the scale of text, anywhere from whisper-quiet labels to bold typographic gestures, while the text always remains minimal and visual-first and the font is thin most of the time. Claude gets this typography guidance from the canvas-design skill in Anthropic's anthropics/skills GitHub repository.